One of Amara's clients insists on English law, although her firm's usual position is Delaware. She wants that exception written down for this case without changing the house rule.

The `matter-workspace` skill in the litigation-legal plugin (Anthropic's claude-for-legal repository) gives each matter a `matter.md` file built from a template. It opens with a work-product header that differs by role according to the plugin config, then records the slug (the matter's short name), opened date, status and confidentiality level. Sections follow for parties, matter type, key facts, matter-specific overrides, related matters and notes on confidentiality.

Her exception belongs under matter-specific overrides, which are deviations from the practice-level playbook that apply to that matter only. The template's own example matches it:

```markdown
- [e.g., "Governing law: must be English law, not Delaware."]
```